**Several `tool_use` blocks in one MCP sampling result**

`tool_use` blocks, the entries through which an LLM requests tool calls in Model Context Protocol (MCP) sampling, can appear more than once in a single result. Every block has its own `id`, even when the same tool is named twice:

```json
"content": [
  {"type": "tool_use", "id": "call_abc123", "name": "get_weather", "input": {"city": "Paris"}},
  {"type": "tool_use", "id": "call_def456", "name": "get_weather", "input": {"city": "London"}}
]
```

Sampling lets a server get generations through the client, and its tool use requires the `sampling.tools` client capability. The feature is deprecated as of protocol version `2026-07-28`; new implementations SHOULD NOT adopt it.